An application whose HTTP client instrumentation already adds trace context and baggage headers doesn't need the Anthropic SDK to send them as well. The SDK can be told to leave these OpenTelemetry headers out while still producing its spans. In the Python SDK, build the client as `client = Anthropic(open_telemetry={"propagation": False})`. The key doing the work is `propagation`, which every Anthropic SDK apart from C# offers.